**Q: My call to create a credential on a Claude Tag Bundle timed out. Is it safe to retry, and when it succeeds, does that mean the secret works?**

Retrying is safe. Create Bundle Credential (`POST /v1/organizations/claude_tag/bundles/{bundle_id}/credentials`) in Anthropic's beta Organization API can be sent again after a timeout or a 5xx error. If the first attempt did store the credential, the repeated request returns 409.

Success does not show that the secret is valid, however. The secret is not tried against the service it is meant for, so the request does not confirm that the service will accept it. No response returns the secret either, which means you cannot read it back from the API to compare it with what you intended to send.